**How do I handle both truncation and rate limits in the Anthropic Python SDK?**

*Can one `except` block catch everything, cut-off answers included?*

It can't, because a truncated answer is a successful Messages API response. Check `response.stop_reason`, the field that says why generation ended, after the call succeeds. Catch `anthropic.APIStatusError` for failed requests and branch on `e.status_code`:

```python
import anthropic

client = anthropic.Anthropic()

try:
    response = client.messages.create(
        model="claude-opus-5-6",
        max_tokens=1024,
        messages=[{"role": "user", "content": "Hello!"}],
    )
    if response.stop_reason == "max_tokens":
        print("Response was truncated")
except anthropic.APIStatusError as e:
    match e.status_code:
        case 429:
            print("Rate limit exceeded")
        case 500:
            print("Server error")
```

Here the `try` body deals with output that reached the `max_tokens` limit. The `except` branch deals with HTTP failures: status 429 means the rate limit was exceeded, and 500 means a server error.